**Claude built the model for my RFQ line and then stopped instead of giving me hours. I assume that pause is intentional?**

It is. You have reached Gate 3, which is step 8 of the rfq-to-quote skill in Claude for Manufacturing. The skill instructs Claude to stop there and announce it, with wording such as: "Paused at Gate 3, step 8. The model for line 1 is built and drafted below. Confirm or correct it; hours are derived from what you confirm." The internal estimating model from step 7 is only a draft at that point. Hours come from whatever the estimator confirms, so Claude waits for you to accept the draft or correct it before deriving them.